**`POST /v1/sessions` with curl: URL and headers**

`POST https://api.anthropic.com/v1/sessions` is the Create Session call of the Claude Managed Agents beta. The documented curl example sends four headers: `Content-Type`, `anthropic-version`, `anthropic-beta` and `Authorization`. The API key comes from the `ANTHROPIC_API_KEY` environment variable and is passed as a bearer token.

```bash
curl https://api.anthropic.com/v1/sessions \
    -H 'Content-Type: application/json' \
    -H 'anthropic-version: 2026-10-21' \
    -H 'anthropic-beta: managed-agents-2026-04-01' \
    -H "Authorization: Bearer $ANTHROPIC_API_KEY" \
    -d '{
          "agent": "agent_011CZkYpogX7uDKUyvBTophP",
          "environment_id": "env_011CZkZ9X2dpNyB7HsEFoRfW"
        }'
```